**Somebody created a claude.ai project in spring and never opened a chat in it. It's in none of my usage reports. How can I get its ID so I can tag it?**

Call List projects in the Compliance API. It returns every project in the organization, including ones nobody has used and classic projects that were deleted, and each project's ID is in the `id` field. Your organization needs the Compliance API turned on, and the calling key needs the `read:compliance_user_data` scope. Handle that key with care, since the scope reads all chats, files, and projects in the organization. Keep it separate from the key you use with the project tag endpoints, which are in beta under `ce-project-tags-2026-10-09`.